**Five mistaken beliefs about Access Transparency**

Access Transparency records Anthropic personnel's views of covered customer content as `anthropic_access` events on the Compliance API Activity Feed. Each statement below is false.

**"Everything at `api.anthropic.com` is covered."** The Claude API is covered for prompts, completions and data embedded directly in API inputs. The Message Batches API and the Files API share that host but are excluded, as they are under zero data retention (ZDR). Claude Code with an API key is covered, because it counts as Claude API traffic.

**"A business plan for the Claude apps is covered."** Claude for Enterprise (claude.ai seats) and Claude for Work are both outside the feature, and so is the Playground in the Claude Console. The consumer plans Claude Free, Pro, Max and Ultra are not eligible.

**"Any cloud that serves Claude produces these events."** Microsoft Foundry does not offer Access Transparency. Amazon Bedrock and Claude Models on Google Cloud (Google managed) are operated by partners, and their own transparency controls apply.

**"The feed can page an on-call engineer the moment content is viewed."** Delivery can take up to 2 business days after the access. The same window applies to `cmek_preserve` events, which record that Anthropic kept content beyond the standard retention window. The feed is not a real-time alerting channel.

**"Automated systems never cause an event."** They never cause `anthropic_access` events, but an automated safety pipeline can initiate a preservation, and a `cmek_preserve` event is written in that case just as it is for a human reviewer. Preservation ordinarily follows human review, yet the event tracks the change in retention state regardless of who made it.